**Async tools and the budget cap in Claude Managed Agents**

A session budget in Claude Managed Agents (beta) limits a session's list cost, the total of its consumption at public list rates. The basic check runs before each model request. Because a request in flight is allowed to finish, model spend beyond the cap is bounded by the cost of one request for each thread. The tool calls in that final response still run, and the web searches and running time they incur are added to list cost.

Sessions with async tools have a further checkpoint. The platform also compares list cost with the cap before each tool call, and once the cap is reached, new calls do not run. The check covers new calls only. Work that is still open continues to add to list cost until it ends, and this includes a call that you allow while the session is at the cap.

The events can arrive in a sequence that surprises a client. The session may first go idle with `requires_action`, waiting for a confirmation or a tool result. After you supply it, the session can return to `running` without making any model request, and only then go idle with `budget_reached`. A handler should not take that brief `running` state as proof that budget remains.

To decide whether the budget paused the session, read `stop_reason` on `session.status_idle`. A single thread can report `end_turn` on its `session.thread_status_idle` event when its last request both crossed the cap and completed its turn.

The budget bounds new work and is not an exact stopping point, so the cap needs a margin.